A freelancer keeps several Claude Code sessions open for different clients. On an old installation, she noticed stretches where every checked action was refused as `temporarily unavailable` until her sign-in credentials were refreshed. She has been logging in again each morning as a precaution.

Those refusals came from auto mode, which sends a request to a classifier model before approving an action automatically. Before v2.1.216, an OAuth token that had expired or been rotated by another session failed each classifier request, and auto mode denied every checked action with that message until the token was refreshed.

From v2.1.216 on, Claude Code handles this case. When a classifier request fails because the OAuth token expired or was rotated by another session, Claude Code refreshes the token and retries the request once. A routine token expiry therefore doesn't surface as the message.